**Pull request feedback on an alert runbook for MCP tunnel rollouts**

The draft below was proposed for a Claude Enterprise MCP tunnel installed with Helm under the name `mcp-tunnel`:

```text
Alert: new tunnel pod not Ready
Priority: low (old pods still serve)
1. kubectl -n mcp-tunnel logs <pod> -c tunnel-client
2. If doctor passes, close the alert.
```

**Priority.** Raise it. The old pods serve only until their next restart, so a rollout that has stalled needs correcting right away.

**Step 1.** One log command can't cover each case, because the status of a new pod decides the fix. Please branch on it:

```bash
# Init:Error or Init:CrashLoopBackOff
kubectl -n mcp-tunnel logs <pod> -c check

# CrashLoopBackOff
kubectl -n mcp-tunnel logs <pod> -c tunnel-client --previous
kubectl -n mcp-tunnel logs <pod> -c mcp-proxy --previous
```

In the `check` log, a certificate error sends the responder to the causes of `tls handshake failed`. Any other error there names a value, which the responder corrects before applying the change. For `CrashLoopBackOff`, read both containers with `--previous`, correct the value that the error names, and apply the change.

**Missing branches.** Add `Pending`: a rollout adds a pod, so confirm that the cluster has room for it. Add a fallback as well. For a status that has no specific fix, correct what `kubectl -n mcp-tunnel describe pod <pod>` names, then apply the change.

**Step 2.** Remove it. `doctor`, the tunnel client's diagnostic command, still passes when the tunnel is at capacity and when the log shows `exceeds limit 100`. A pod that is `Running` without being Ready needs two checks, one on the tunnel client's connection and one on the tunnel's capacity.

If this tunnel is a research preview tunnel, note that these steps hold only from release 3.0.0.